**Finding out which Anthropic-managed Skills are available (Python)**

Before asking Claude to build a file with Agent Skills, a developer can check which Anthropic-managed Skills exist in the Claude API. There are four identifiers to expect: `pptx`, `xlsx`, `docx`, and `pdf`. This Python excerpt, which assumes imports and client setup come earlier in the script, prints each identifier beside its display name:

```python
# List Anthropic-managed Skills
skills = client.skills.list(source="anthropic")

for skill in skills.data:
    print(f"{skill.id}: {skill.display_name}")
```

The call doing the work is the Skills API's list method, `client.skills.list`, given the argument `source="anthropic"`.